Pub-quiz players using a trivia app notice short pauses before the host agent starts on their answer, and the developer wants idle machines to pick up queued work sooner. The app runs several self-hosted Claude Managed Agents servers with `store.backend: postgres`.

The relevant setting is `scheduler.claim_poll_interval` (`CMA_SCHEDULER__CLAIM_POLL_INTERVAL`). It controls how often a server with a free turn slot looks in the database for waiting work. The default is `1s` and the minimum is `50ms`, so a value such as `200ms` is allowed and `10ms` isn't. A shorter interval means that each server with a free slot checks the database more often.

It concerns only servers with a free slot. If every slot is taken, look at `scheduler.max_concurrent_turns`, the most turns that one server runs at once. Both settings apply only with `store.backend: postgres`, not with `memory`.